# Ticket replies: four controls with an empty attestation

These tickets came from a daily job that compares stored Activity Feed activities with Security posture results from the Claude Compliance API. In each, the response entry has `attestation` set to `null`.

**Ticket A: newest activity is `cleared`.** Closing as a Match. The same holds when nothing is stored. Both cases have one exception: `status` `failed` with a `null` `current_value`. A newest `lapsed` activity is also a Match.

**Ticket B: `renewed` with `completed`, and `status` is `failed` with a `current_value`.** The activity was created after our first run (the `evaluated_at` of the organization's first 200), and this is the first run to compare it. Flagging for review now, with no wait: the Security posture page may show a failing check as Passed. Outside those conditions, an `attested`, `changed`, or `renewed` activity with `completed` is Expected, because the response never shows it, as long as `status` is neither `not_attested` nor `failed` with a `null` `current_value`.

**Ticket C: `attested` as Failed (`control_failed`), `status` `failed`.** Expected, with nothing to compare. For `attested`, `changed`, or `renewed`, any status that the automatic check gives is also accepted, and so is `not_attested` from the end date (`review_date`, in UTC) on. We act once when `status` leaves `failed` from the end date on.

**Ticket D: `changed` with `accepted_risk`, `status` `matches_profile`.** Expected; `passed` and `exceeds_baseline` are handled identically. We store a placeholder, a record kept apart from stored activities that stands in for what one side lacks. An `attested`, `changed`, or `renewed` activity that fits no earlier decision-table row also gets a placeholder, but it is a Look into: most likely cleared, and flagged for review once.